**Regex versus BM25 tool search: three differences**

`tool_search_tool_regex_20251119` and `tool_search_tool_bm25_20251119` are the two variants of the Claude API's tool search tool, with which Claude 4.5 and later models find tools in a large catalog. They differ in query style, in the input field that carries the search, and in maximum length.

| Variant | Query style | Input field | Maximum length |
|---|---|---|---|
| Regex | Python `re.search()` pattern | `pattern` | 200 characters |
| BM25 | Natural language | `query` | 500 characters |

In both cases the field sits inside the `input` of the `server_tool_use` block that records Claude's search.